A chat interface has displayed part of a streamed Claude API answer when a second model steps in after a refusal. The interface can leave those words in place, since the incoming model picks up from the text delivered so far. This continuation is how server-side fallback, a beta feature of Claude Platform, behaves at a mid-stream handover. The text should be dropped if the response ends with the stop reason `refusal`.